**I figured the top-level `usage` numbers cover everything the server did for my request, compaction included. Right?**

No, compaction tokens are left out. Compaction is the server-side request that summarizes a context being closed, and the beta Messages API (`POST /v1/messages`) reports its token usage as an entry with `type: "compaction"` in `usage.iterations`, the per-iteration breakdown. The tokens in that entry are not counted in top-level fields such as `usage.input_tokens` and `usage.output_tokens`.

To track what compaction used, go through `usage.iterations` and read `input_tokens`, `output_tokens`, `cache_creation_input_tokens` and `cache_read_input_tokens` from each `compaction` entry. Those figures describe the summarizing request, not the size of the context it closed.